A logistics coordinator runs several AI agents that help plan deliveries, and she wants them to have a memory that belongs to her account and that relates to real locations. She looks through the Claude marketplace for something that fits. One entry there is Emem, a plugin listed at claude.com/marketplace/plugins/emem. Its listing describes it as "Signed-in memory for AI agents, grounded in the physical world." Both halves of that phrase match her need. "Signed-in" refers to the fact that a user signs in when connecting to Emem, and the listing says notes, files and observations stay private to that account. The physical-world side shows in the listing's world fact agent, which can be asked about any place.